Whenever a generated query crashes, a sales operations manager copies the database error, pastes it back to Claude and asks for a fix. She would like the tool to do that without her.

Query self-improvement, described in the Claude Cookbook's Text to SQL guide (published September 23, 2024), automates that cycle. It is a loop: the SQL that Claude generates is executed, and if execution fails, Claude analyzes the error and rewrites the query. The guide's Python version uses the Anthropic SDK with `claude-sonnet-5-5` and allows three attempts by default.

The guide names three benefits. The loop catches and responds to SQL syntax errors and other execution issues, it lets the model refine its output iteratively, and it increases the likelihood of a valid, executable query. A query that runs can still give the wrong answer, and the loop does not check for that.